A portfolio manager who holds shares in an acquirer suspects that simply adding the two companies' profits overstates what each share will earn after the deal. She wants to see the adjustments line by line.

Step 4 of the merger-model skill, from the investment-banking plugin in Anthropic's anthropics/financial-services repository, calculates pro forma EPS (earnings per share of the combined company) year by year for Years 1 to 3. Pro forma net income is built from acquirer net income, target net income and four after-tax items: synergies, foregone interest on cash, new debt interest and intangible amortization. The table then shows pro forma shares, pro forma EPS and Accretion / (Dilution) %. Its three columns are Standalone, Pro Forma and Accretion/(Dilution), so she can compare the combined result with standalone figures in each of the three years.